**"Set benchmarks for the progress that matters to you"**

AI Fluency for Scientists (beta), a Claude Academy course, has a part titled "Set benchmarks for the progress that matters to you." It holds that new models come out often and that their public scores say little about your own work. Learners build their own benchmark, a repeatable way to measure whether AI is getting better at the tasks they care about, and they decide in advance what they will do when it is. With it they can tell in minutes whether a new model is better at their work.